Once a week, a farmers' market newsletter script sends vendors' stall updates to Claude and gets back produce, price and stall number. Its author wonders whether last Saturday's updates, or the field layout sent with them, are still held when the next run starts.

For structured outputs on `/v1/messages`, zero data retention (ZDR) eligibility is qualified, with restrictions for Covered Models. Under ZDR, prompts and responses aren't retained beyond the API response, unless a model's own data retention requirements apply or retention is needed to comply with law or combat misuse.

The one cached item is the JSON schema sent in `output_config.format`. The Claude API keeps it temporarily for optimization, for up to 24 hours since its last use. With seven days between runs, that window has closed before the script sends the schema again.